**I assumed an open tool call stays open until my client replies. Can it end some other way?**

Yes, the server can close it first. With async tools in Claude Managed Agents, the agent starts scripts that make tool calls, and when the server ends a script it closes that script's open calls. That happens, for example, when the agent ends the script, or when you send a `user.interrupt`. An interrupt isn't selective: it ends all scripts on the threads it reaches.

One more trigger works differently. If you remove a tool from the primary thread's agent, the server closes a waiting call to that tool, but the script that made the call continues. In each case the server writes an error result for the closed call and ignores a later answer.